**Q: I maintain a project that gets outside contributions. Can I ask Claude to run the tests before it commits, on any PR?**

A: Not on every one. With the Claude Code GitHub Action (anthropics/claude-code-action), you can instruct Claude in your request to run tests locally before committing. The exception is a pull request whose author does not have write access to the repository, where that option isn't available.

Pull requests from forks have a further requirement: they need `allow_fork_prs: "true"`. For those, the action's FAQ points to its Security documentation for another way to get test results.